**Our app edits conversation history, and we're upgrading to Claude Sonnet 5.6. If we skip the thinking binding beta, are we exempt from the history-editing enforcement?**

You aren't. On Claude Sonnet 5.6 the history-editing enforcement applies to every account, and the same holds for Claude Opus 5.6, Claude Fable 5.2 and Claude Mythos 5.2.

The beta `thinking-binding-controls-2026-08-01` is what enables the thinking block-binding controls, `thinking.block_binding` and `input_transformations`. It's available on the Claude API, Claude Platform on AWS, Amazon Bedrock and Vertex AI, and it's unconfirmed on Microsoft Foundry. Wherever that beta header is rejected, the alternative is strip-and-retry.